**`budget` in a Claude Approvals classifier**

The optional `budget` key in a custom classifier's `def.yml` sets `time`, `cost`, or both. `time` is in whole seconds, with a default of `600` and a maximum of `3600`. `cost` is in whole US dollars, and `10` is both its default and its maximum. A run that reaches either limit stops, and a rule's condition then reads `incomplete`. A request above the maximum gives the run the maximum, and Approvals warns you. Claude Approvals is in public beta on Team and Enterprise plans.

```yaml
budget: { time: 300, cost: 5 }
```